**Choosing which store to list on Amazon Bedrock**

A request for memories has to say which memory store to read from. In the Claude API beta on Amazon Bedrock, that choice goes in the URL path as a string ID beginning with `memstore_`:

```
GET /anthropic/v1/memory_stores/memstore_01Wf3kQ8tZxB2mVr7HcJ4aNd/memories
```

The segment after `memory_stores/` is the `memory_store_id` path parameter, and the List Memories endpoint has no other path parameter.